`UpdateComplianceSettings` authorizes a change to the Compliance API setting on Claude Platform on AWS. It is an `aws-external-anthropic` IAM action, as is `GetAccountPrograms`, which shows what Anthropic has approved for your organization. Neither concerns storage directly, yet both are part of the permissions for setting up Enterprise Frontier Safeguards (beta). A policy that you write yourself allows the two actions on `Resource: "*"`.